**Q: If I can only afford to iterate on part of my Claude app's eval set, should I just pick cases at random?**

There's a better selection rule: keep the discriminating cases. Take the baseline run, in which each case was repeated over several reps, and rank the cases by how much their results varied across those reps. Keep the top K by that variance and run the hill-climb rounds on that trimmed set.

Trimming comes with a final step. Once the loop has a winner, run the full set on both the baseline and the winning configuration to confirm the result. Agree on the trimmed set up front and keep it the same from round to round by default; never shrink it silently to fit the budget.